**`ema_setup_endpoint`**

`ema_setup_endpoint` is the one extra field in the token response during express admin setup, part of Enterprise Managed Auth for Claude connectors (Team and Enterprise plans). Its value is an `https` URL on the same origin as the issuer, the token endpoint, or the MCP server. The response includes no refresh token.

```json
{
  "access_token": "setup-access-token",
  "token_type": "Bearer",
  "expires_in": 300,
  "scope": "ema_issuer:manage",
  "ema_setup_endpoint": "https://auth.example.com/ema/trusted-issuer"
}
```